Lena must hand a query on sessions and revenue by subscription plan to a new hire, who needs to follow its logic.

The "CTEs for Readability" pattern in the `sql-queries` skill of Anthropic's data plugin chains commented, named CTEs (common table expressions, defined under `WITH`) in three steps: base population, user-level metrics, then summary.

```sql
WITH
-- Step 1: Define the base population
base_users AS (
    SELECT user_id, created_at, plan_type
    FROM users
    WHERE created_at >= DATE '2024-01-01'
      AND status = 'active'
),

-- Step 2: Calculate user-level metrics
user_metrics AS (
    SELECT
        u.user_id,
        u.plan_type,
        COUNT(DISTINCT e.session_id) as session_count,
        SUM(e.revenue) as total_revenue
    FROM base_users u
    LEFT JOIN events e ON u.user_id = e.user_id
    GROUP BY u.user_id, u.plan_type
),

-- Step 3: Aggregate to summary level
summary AS (
    SELECT
        plan_type,
        COUNT(*) as user_count,
        AVG(session_count) as avg_sessions,
        SUM(total_revenue) as total_revenue
    FROM user_metrics
    GROUP BY plan_type
)

SELECT * FROM summary ORDER BY total_revenue DESC;
```

Each step reads the one before it, so the new hire can follow the query from top to bottom. The final `SELECT` stays short because it only reads and orders `summary`.